**Niteshift: an overview**

Niteshift appears in the Claude Marketplace under the label "Agent Cloud Platform", marked as powered by Claude. The company describes its product in two ways: as a cloud agent platform, and as a cloud development stack built for every coding agent. Its intended users are fast-moving AI-native teams that want to raise their product velocity.

The product rests on a division of labor. By Niteshift's account, Claude and the Claude Code harness power the platform. That arrangement, the company says, leaves it free to concentrate on a reliable cloud dev environment, with the purpose of removing the bottlenecks that hold agents back.

Niteshift makes two further claims about what this environment gives a team. The first concerns trust in an agent's output. Every change is said to be grounded in a fully verifiable system, so that a team can merge with confidence. A verified change arrives with three pieces of evidence:

- a live preview
- a video walkthrough
- passing CI checks

The second claim, which Niteshift presents under the heading "Development for All", concerns consistency across a team. According to the company, one setup standardizes the dev environment for the whole team. Any later change or optimization then benefits each member immediately, whether that person is technical or not.